An escape room in Madrid gives stuck teams a tablet that hands out hints, powered by Claude Sonnet 5.6. The hints are meant to be in Spanish, yet players keep typing in English clue words copied off the walls, and nothing in the request says which language to use.

With no instruction, Claude models such as Sonnet 5.6 infer the response language from the conversation. A production application should state the target language explicitly instead of depending on that inference.

The most reliable place is the system prompt, the instruction passed in the `system` parameter of a Messages API request, because it keeps the instruction stable across every turn of the conversation. For the hint tablet the developer sets it to: `Always respond in Spanish, regardless of the language the user writes in.`